**Q: We have a parent organization with several linked Claude Enterprise orgs under it. Can one key read a child org's plugin marketplaces?**

It can, if it is a `read:org_audit` or `read:compliance_org_data` key that was created for all of the parent's linked organizations. Call `GET /v1/organizations/plugin_marketplaces` with the `organization_id` query parameter, and the endpoint reads that child instead of the organization the key was created in. The value may be the child's UUID or its `org_`-prefixed ID.

Two errors are possible:

- **400** when the value is neither a UUID nor an `org_`-prefixed ID.
- **404** when the organization isn't a child of the key's parent, or when the Plugins API isn't available there.

A `read:compliance_org_data` key also works only while the Compliance API is enabled.